Generic answers are what an AI tends to produce when it knows nothing about a scientist's work. The remedy is to supply the context it needs and keep that context in place from one session to the next. A learner who does this ends up with five experiments to try and an AI familiar with their research, their methods and their goals. Claude Academy's AI Fluency for Scientists beta course covers it under "Give AI the context and goals it needs."